**An AWS key is different from Claude Platform on AWS**

Holding a key in AWS KMS and using Claude Platform on AWS are separate matters. An organization on Claude Platform can add an AWS KMS key as a customer-managed encryption key (CMEK) with the Admin API's create, validate, and attach calls. An organization on Claude Platform on AWS follows the CMEK setup page for that product instead. The same exception covers Claude Enterprise and Claude Models on Google Cloud (Anthropic managed).